When a Domino workload needs data held in an external source, the options include AWS S3 via the Mountpoint CSI driver and External Data Volumes, while credentials can be propagated with AWS IRSA or Azure Entra ID. The Domino Data Lab plugin, listed in the Claude marketplace for data science teams, addresses these external connections in a component called `domino-data-connectivity`.